Creating an agent in Claude Managed Agents (beta) looks slightly different in each language. Go developers write `client.Beta.Agents.New(...)`, while C# uses `client.Beta.Agents.Create(...)`. Java and Rust share the chained form `client.beta().agents().create(...)`, and PHP uses arrows: `$client->beta->agents->create(...)`. From a terminal, run `ant beta:agents create` with the CLI or send `POST /v1/agents` with curl. In Python, the call is `client.beta.agents.create(...)`.